A moving company's quoting tool is a .NET application hosted on AWS. Its maintainer wants Claude to turn a customer's list of furniture into a polite quote email, and he would like typed C# calls instead of JSON strings.

The C# SDK reaches Claude in Amazon Bedrock on the `bedrock-mantle` endpoint through one package:

```bash
dotnet add package Anthropic.Bedrock
```

That package provides `AnthropicBedrockMantleClient`, configured with an `AwsRegion` property:

```csharp
using Anthropic.Bedrock;
using Anthropic.Models.Messages;

var client = new AnthropicBedrockMantleClient(new() { AwsRegion = "us-east-1" });

var message = await client.Messages.Create(new()
{
    Model = "anthropic.claude-opus-5-5",
    MaxTokens = 1024,
    Messages = [new UserMessageParam { Content = "Draft a quote email for moving a piano." }],
});

foreach (var item in message.Content)
{
    if (item.Value is TextBlock block)
    {
        Console.WriteLine(block.Text);
        break;
    }
}
```

A user turn is written as a `UserMessageParam`. To get the email text, the loop inspects the items of `message.Content` and stops at the first one whose `Value` is a `TextBlock`.